**Why does the Claude API bill far more output tokens than the text I got back?**

*My reply is two paragraphs, but the output token count is several times that. Is the counter broken?*

The counter is fine. The difference is thinking, the reasoning that Claude does before it answers. Output tokens include all of that reasoning, yet the response carries only a summary of it, or no thinking text at all. What you can read is therefore shorter than what was generated.

To see how much of the total was reasoning, read this field in the response:

```text
usage.output_tokens_details.thinking_tokens
```

It reports the share of output tokens spent on thinking, which explains the gap between the count and the visible text.